A plant needs to know which commercial rates still await confirmation, and it can learn that from a name alone. A line such as "burden rate — not confirmed, quote-build is running on a placeholder" says which rate is open and which skill is affected, while leaving the figure out. Names without values is the rule for the gaps list kept by Claude for Manufacturing, a plugin in Anthropic's claude-plugins-official GitHub repository.